**Permission policies: one decision for each scripted call**

Permission policies apply separately to every call that a script makes when a Claude Managed Agents (beta) agent uses async tools, the feature that has the agent call tools from scripts. A call that needs confirmation does not start until you allow it. Custom tools put that duty on you: your client has to hold the call until you allow it.